**Q: QuickDesign image approval: which link should the agent share?**

The QuickDesign skill (a Claude Code skill in anthropics/claude-plugins-community) prefers R2, `library.quickdesign.io` or `ext.quickdesign.io` URLs when it shows a rendered image for approval. It ranks them above temporary provider URLs such as `tempfile.aiquickdraw.com` or `fal.media`. According to the skill, the preferred URLs are stable, never expire and route via the QuickDesign CDN.

To find the R2 link, the agent reads `storage_urls[0]` from the QuickDesign CLI, which carries it once the storage upload has completed. The provider URL is a fallback, to be used only while that upload hasn't finished.